**Q: Our audit turned up five ways the harness invalidates Claude's thinking blocks. My plan is one big PR, sorted by how many requests each one fails. Any objections?**

Two. First, rank by reasoning lost, meaning the turns of reasoning each cause costs. On Claude API models with preserved thinking, such as Claude Mythos 5.1, a stale block fails on every request that replays it, so request counts overstate the damage. Second, write one diff per cause and re-measure after each. Compare two numbers before and after: the share of conversations with a break, and the first-break turn, where a conversation first loses its reasoning. Those results tell you whether to keep or revert that diff.